**Handing cloudflared its token before the stack starts**

Before an MCP tunnel's containers come up, the host shell must hold the tunnel token so that Docker Compose can pass it to `cloudflared`, the only long-running service given that value. With programmatic access, the token is read from disk:

```bash
export TUNNEL_TOKEN=$(sudo cat data/tunnel-token)
docker compose up -d
```

A manual install uses the string copied from the Claude Console, in the form `export TUNNEL_TOKEN='eyJ...'`, and then the same `up` command. In both flows for MCP tunnels on Claude Platform, which are in research preview, the environment variable is named `TUNNEL_TOKEN`.